Public Holdings, the connector that brings a Public investment portfolio into Claude, includes several tools for accounts, the portfolio and orders. Among them are `get_accounts`, `get_portfolio`, `get_history`, `get_order` and `get_orders`. The two order tools are separate entries, one with a singular name and one with a plural name, in the connector's list of 24 tools.